**I'm new to Managed Agents. How does my agent get hold of my repo and data files when a session starts?**

You mount them with the `resources` parameter. When you create a session through `POST /v1/sessions` in the beta Claude API, the optional `resources` array lists what should be mounted into the session's container. Three kinds of resource are supported: GitHub repositories, files and memory stores.

This is separate from `environment_id`. That required parameter points to the environment that defines the container's configuration, while `resources` names what gets mounted into the container for this session. For your case, add an entry for the GitHub repository and entries for the files.